# Briefing: advisors, inline agents and predefined agents in Claude Managed Agents

The beta Claude Managed Agents API has a group of multiagent settings that govern whether an agent can bring in another model or other agents. Three concepts in that group are easy to confuse.

**Advisor.** `BetaManagedAgentsMultiagentAdvisor` determines whether the primary thread of a session can consult an advisor model. It is either enabled or disabled, and its parameter form, `BetaManagedAgentsMultiagentAdvisorParams`, offers the same two variants.

**Inline agents.** An inline agent is defined by the agent itself, and it is not saved. The definition happens in one of two places: in the plan of a workflow run, or at the moment the agent spawns a session thread. Whether the agent is permitted to do this is set by `BetaManagedAgentsMultiagentInlineAgents`, which has an enabled and a disabled variant.

**Predefined agents.** These are named ahead of time in a `predefined_agents` list. One entry in the list has the type `BetaManagedAgentsMultiagentPredefinedAgentParams` and can take three forms:

1. an agent ID string
2. an `agent` reference, which may include a `version`
3. `self`, meaning the agent that owns this configuration

The last two concepts interact in the subagents setting, which controls whether the agent can spawn session threads. When subagents are enabled, each thread runs either a predefined agent, which is a saved agent, or an inline agent. If `inline_agents` is disabled there, `predefined_agents` must name at least one agent.